**`prefix_mismatch_behavior` left unset in the October 2026 cache tests**

`prefix_mismatch_behavior` was not set on the requests in Anthropic's October 2026 prompt cache tests. Every request sent an earlier thinking block back, and the API let the failing thinking blocks through, so system prompt edits were accepted. That acceptance is not guaranteed. On the Claude API, the same edit can get a 400 error from prefix checks on thinking blocks, on Claude Fable 5.1, Claude Opus 5.5, Claude Sonnet 5.5, and Claude Haiku 5.5.